Seven platforms offer a stable way for Claude to save files in one conversation and read them in another. Three are tied to AWS: Claude Platform on AWS, Amazon Bedrock and Amazon Bedrock (bedrock-runtime). Two are Claude Models on Google Cloud, in Google managed and Anthropic managed forms. Microsoft Foundry and the Claude API complete the set. The feature in question is the memory tool for Claude 4 and later models.